**Questions and Answers on Anthropic's "Best practices for prompt engineering for 2026"**

*How does Anthropic define prompt engineering?*
It is the craft of structuring instructions to get better outputs from AI models, covering how queries are phrased, style is specified, context is provided and the model's behavior is guided. A well-engineered prompt gets there in one shot, the article says, whereas a poorly structured one might need several exchanges to clarify intent.

*Which techniques count as core, and when are advanced ones worthwhile?*
The five core techniques are being explicit and clear, providing context and motivation, being specific, using examples, and giving the model permission to express uncertainty. Advanced techniques include prefilling (starting the AI's response for it) and chain of thought prompting (requesting step-by-step reasoning before the answer). Anthropic says they shine for agentic solutions, complex data structures and multi-stage problems.

*What does an explicit prompt look like?*
It tells the model exactly what you want to see and leaves nothing to inference. The article extends "Create an analytics dashboard" with "Include as many relevant features and interactions as possible. Go beyond the basics to create a fully-featured implementation," a signal to exceed the minimum.

*How did the article get JSON without a preamble?*
The November 10, 2025 article showed API prefilling, with this message placed last in the messages list, after the user message:

```
{"role": "assistant", "content": "{"}
```

The model then continues from the opening brace, according to the article, which named no model version for the example. For chat interfaces, it offered an approximation: "Output only valid JSON with no preamble. Begin your response with an opening brace."